**Resumable Messages on the Claude API: supported and earlier models**

Resumable Messages, a beta turned on with the `resumption-2026-10-08` header, let a long assistant turn pause and finish in another request. Support on the Claude API covers Claude Opus 4.8 along with Claude 5 and later models, and a cloud platform might offer a shorter list. Models earlier than these don't reject the request. They accept it, but they can pause only directly after a server tool call or a server tool result.